**How to make a first Claude Tag API call in Python**

The Claude Tag API, a beta for Claude Enterprise organizations, manages the settings of Claude Tag, which is Claude working as a teammate in Slack. Listing the connected Slack workspaces is a good first call, because it returns the Slack ID that channel setup needs later.

1. Confirm that Claude Tag is set up with at least one Slack workspace or Enterprise Grid.
2. Ask your organization's primary owner for an Enterprise Admin API key. Request the `read:claude_tag` scope, and add `write:claude_tag` if you plan to make changes.
3. Put the key in the `ANTHROPIC_API_KEY` environment variable, where the client in this sample reads it.
4. Run the list call with the Python SDK:

```python
import anthropic

client = anthropic.Anthropic()

workspaces = client.beta.organization.claude_tag.slack_workspaces.list()

for workspace in workspaces:
    print(f"{workspace.id}: {workspace.slack.workspace_id}")
```

The loop needs no pagination logic, since iterating over the result fetches further pages as needed.

Notice that the code sets no beta header. Every request to this API has to carry the beta value `experimental-claude-tag-2026-10-21`, and the SDK supplies it for you, as does the `ant` CLI. If you write raw HTTP requests instead, send that value in the beta header yourself on each one.

Each item in the list has the type `slack_workspace` and carries two identifiers. The `id` field holds the ID that this API assigns, for example `slws_011CZkZnWa7xPc3uJfZe5LgT`. The `slack.workspace_id` field holds Slack's own ID, for example `T01ABCD2EFG`. Copy the second one when you go on to set up a channel.